While writing an onboarding guide for new hires, Anika, a technical writer at a software consultancy, reaches the part about letting an AI assistant look things up in Microsoft's documentation. She wants the guide to give the exact names that colleagues should recognize, since vague descriptions lead to confused questions later.

The service is the Microsoft Learn MCP Server, offered in the Claude marketplace as the Microsoft Learn plugin. A tool here is a named function that the server makes available to an AI client, and this server provides three:

```
microsoft_docs_search
microsoft_docs_fetch
microsoft_code_sample_search
```

The names line up with the server's three abilities. `microsoft_docs_search` corresponds to searching through documentation, `microsoft_docs_fetch` to fetching a complete article, and `microsoft_code_sample_search` to searching through code samples. Anika copies all three into her guide, underscores included.